**`evaluated_permission == :ask` on tool-use events (Anthropic Ruby SDK)**

`:ask` is the value of `event.evaluated_permission` that marks a Claude Managed Agents (beta) tool call as paused until you decide on it. Check for it on `:"agent.tool_use"` and `:"agent.mcp_tool_use"` events, both of which also give the tool's name in `event.name`. Two permission policies lead to it: `always_ask`, and `auto` in cases where no determination was made.

```ruby
case event.type
in :"agent.tool_use" | :"agent.mcp_tool_use"
  puts "\n[Using tool: #{event.name}]"
  puts "waiting for a decision" if event.evaluated_permission == :ask
else
  # other event types
end
```